Inside a courier company's dispatch console sits a scheduled job with a puzzling shape. It sends the routing rules to Claude, asks for a single token of reply and throws that token away. A comment explains that it keeps the first dispatcher's question fast.

That job is the `max_tokens: 1` workaround for warming the Claude prompt cache. Where the request allows it, `max_tokens: 0` is the preferred form on the Messages API. Nothing is generated, so no stray token has to be discarded, no output tokens are billed, and a reader of the code can see that the call exists only to warm the cache. A cache write charge still applies if the prefix is not cached.

Zero is not accepted with `stream: true`, `thinking.type: "enabled"`, `output_config.format`, a `tool_choice` of type `"tool"` or `"any"`, or inside Message Batches.